**Getting an end customer to the Verification Portal**

An application on the Claude API that needs to send a user profile's end customer to the Verification Portal does so with a link. The application requests that link for the specific profile, receives a URL in the response, and gives the URL to the end customer. The endpoint that produces the link is Create Action URL, which belongs to the Claude API's beta user profiles API.